Download Skill Version Content is an endpoint of the Claude API's beta Skills API. It is a GET request that downloads a skill version's content as a zip archive. Its path extends the address of a single version, which names the skill through `{skill_id}` and the version through `{version}`, with a final `/content` segment.

```
GET /v1/skills/{skill_id}/versions/{version}/content
```